Writing the on-call runbook for a smart-thermostat support chat, an engineer wants to explain how to tell spending stops apart on Claude Platform on AWS. His draft assumes every one of them returns HTTP 429.

That holds only for the monthly spend cap that comes with the usage tier. An administrator can also set lower monthly spend limits, for the organization or for a single workspace. When usage reaches one of these self-set limits, requests fail with HTTP 400.

The ways out differ too. After a self-set limit is hit, failures continue until 00:00 UTC on the first day of the next month, or until the limit is raised or removed. An Admin manages limits at `platform.claude.com/spending/spend-limits` in the Claude Console. The tier cap's HTTP 429 lifts at the same monthly reset or when the organization moves to a higher tier.